**If our pinned proxy goes down, does Claude Desktop on 3P just go direct?**

With `egressProxyUrl`, no. When the proxy named in that managed configuration key is unreachable, requests fail, and the app does not fall back to a direct connection. Plan for failed requests during an outage of a proxy such as `http://proxy.example.com:8080`.

Two nearby cases behave differently. An `egressProxyUrl` address that lacks `http://` or `https://`, or that includes a user name and password, is ignored, and the app follows the OS proxy settings. A PAC script pinned with the other key, `egressProxyPacUrl`, that cannot be downloaded leaves the app connecting directly. Both keys require Claude Desktop 1.44121.1 or later.